Priya runs a two-person consultancy and has just connected Claude to her video meetings. Several things break in the first hour, and she wants a single reference that sorts the failures by kind.

The Zoom plugin, a partner-built Claude plugin in the GitHub repository anthropics/knowledge-work-plugins, has one. Its zoom-mcp skill includes a troubleshooting guide titled "Common Errors — Zoom MCP Server", kept at `partner-built/zoom-plugin/skills/zoom-mcp/troubleshooting/common-errors.md`. The guide diagnoses the most frequent issues with the Zoom MCP server, the endpoint that exposes Zoom tools such as `search_meetings` and `recordings_list`.

It is divided into five groups: authentication issues, scope issues, search and retrieval issues, connection issues, and parameter and call-handling issues. Priya can match an error message or symptom to its group, and most entries then give a cause, a fix or the required permission scope.